Ceviche is a finance operations platform built for venture funds and fund administrators. It handles bills, approvals and allocations across funds and entities. Ceviche also appears as a plugin in the Claude marketplace, where its listing offers a way to ask questions about a fund's bills, approvals and allocations. That access is read-only.